Professor Nakamura wants his new housing clinic students to write their own motions from scratch, with coaching but no ghostwriting. He also wants to see how each student is progressing.

The `teach` posture of the draft skill fits this goal. The skill belongs to the legal-clinic plugin in Anthropic's claude-for-legal repository, and the posture is chosen through the `pedagogy_posture` setting in the supervisor's guide for the practice area.

Under `teach`, Claude is told not to produce the work product. It asks the student to draft it, gives feedback, and asks leading questions when the student is stuck. A model paragraph appears only after two attempts, and only for the part of the document that the student is stuck on. The skill also tells Claude to track what the student got right and wrong so that the supervisor can see progress.